**Q: What did the UI state design for the email agent demo add to its WebSocket protocol?**

Three message types. The email agent demo in the anthropics/claude-agent-sdk-demos repository has a UI State and Components Specification, which is an undated design proposal and should not be read as a description of shipped behavior. From server to client it adds `ui_state_update`, sent when persistent UI data (such as expenses or tasks) is created or changed, and `component_instance`, which tells the chat to render a React component. From client to server it adds a single message, `component_action`, which a component sends when it triggers an action. So the split is two new messages going down to clients and one going up to the server.